"Running on AWS" is not specific enough to say which APIs come with Claude's thinking, the reasoning step before an answer. For Messages API requests, any of the three AWS offerings will do, and all models are covered. For Managed Agents the choice narrows to one, because neither Amazon Bedrock nor Amazon Bedrock (bedrock-runtime) lists thinking for that API. The AWS offering that lists thinking for both the Messages API and Managed Agents is Claude Platform on AWS.